**I keep project files on an external drive and use Cowork on my Mac. Do I have to quit Claude every time I want to eject the drive?**

You shouldn't normally need to on a current version. Claude Desktop v5.11492.0 (2026-11-12) improved ejecting external drives with Cowork on macOS. Claude tries to release a drive shortly after a command on it ends, so that you can eject the drive while Claude is still open. The release described this as an attempt made a short time after the command finishes, so if an eject fails right after Claude ran something on the drive, wait a little and try again.